`mcp-tunnel-3` is an example of the kind of name to give a new install of the Claude Enterprise MCP tunnel stack when an install named `mcp-tunnel` already exists. The existing install should be left alone, because reusing its name can replace the stack that's running. After you choose the new name, substitute it for `mcp-tunnel` in each step and command, during setup and afterward. That substitution applies to the new install only.